**Q:** Our login screen lists several ways to sign in. My plan was to give Claude its own banner at the top, away from that list. Good idea?

**A:** Keep it with the list. The placement guidance for the Claude sign-in button in Claude Platform OAuth is to put it next to your application's other sign-in options. On your screen, that means "Sign in with Claude" joins the group of choices people already pick from, instead of sitting in a separate banner. This button is the one for signing in with Claude; Linked billing has a button of its own. Bear in mind that Claude Platform OAuth is a beta, so its behavior can change and it might not be suitable for production use.